**Finding out that an upload is too large**

By default the Claude API downscales an image that exceeds the model's long-edge or visual-token limit without saying so, which changes what returned coordinates mean. A developer who prefers a visible failure can have such a request answered with a 400 that states the size that fits, then resize to it and send again. The behavior is set per image block, through the `oversized_image` key of `transformations`:

```json
"transformations": {"oversized_image": "error"}
```